**`Read` deny rules for searches from Code Mode code**

A `Read` deny rule, such as `Read(./secrets/**)`, is the rule to write when file searches of a particular path must be restricted in Code Mode. Code Mode is Claude Code's experimental feature in which Claude writes JavaScript that makes tool calls, and by default that code can search with the `Grep` and `Glob` tools. Use the `Read` rule in place of a `Grep` or `Glob` path rule, and check what `Read` rules cover before you depend on it.